# Questions and Answers: Naming Tools in Web Fetch Filters in the Claude Messages API

**What does `WebFetchURLSources` control?**
It controls which sources add to the set of URLs that web fetch may fetch. Its keys are `user_input` and two tool filters, and every key is a tagged variant, a value chosen from a fixed group of named options.

**Which option takes results from just a few chosen tools?**
The `only` option of a tool filter does that, taking the named tools' results and no others. The `except` option is the reverse and takes every result but those of the named tools. A filter can also be `all` or `none`.

**Can `user_input` be set to `only` or `except`?**
It cannot. The `user_input` key is either `all` or `none`.

**How is a tool named in a filter?**
Each item in the filter's `tools` is a `WebFetchURLSourceToolReference`, made of `type: "tool_reference"` and a string field called `name`. The separate `ToolReferenceBlock` type has the same `type` value but uses a field called `tool_name`.

**Can a filter name any tool?**
The named tool must be declared in the `tools[]` of the request that contains the filter.

**Is there a limit on available tools?**
There is a limit on their number or their size. When the tools available after a message exceed it, the Messages API answers with HTTP status 400 and `error_code: "available_tools_limit_exceeded"`. The error's `details` is an `AvailableToolsLimitExceededErrorDetails` object, which repeats the same `error_code`.